Kenji, a field engineer, opens Claude Code at a remote site where the connection to `api.anthropic.com` keeps dropping. Some days it starts normally, and on other days it refuses to start. He is signed in with his company's Claude for Enterprise login.

The difference lies in the cached copy of his organization's server-managed settings, the policy that Claude Code fetches from Anthropic's servers. While the API is unreachable, a cached copy that hasn't expired is applied, with some exceptions. If the copy has expired or doesn't exist, a session on a saved Team or Enterprise claude.ai login usually cannot start. A session that does manage to start may run with no server-managed settings until one fetch goes through.

A stricter rule holds under `forceRemoteSettingsRefresh: true` or a Claude apps gateway sign-in: the CLI exits at startup even with a cache, apart from `claude auth` subcommands.